**`Mcp-Method`, `Mcp-Name` and `x-mcp-header`**

`Mcp-Method` and `Mcp-Name` are standard request headers of the Model Context Protocol (MCP). The 2026-07-28 revision of the MCP specification made them required on POST requests over the Streamable HTTP transport. `x-mcp-header` came from the same change, SEP-2243, and added support for custom headers taken from tool parameters. The header requirement was stated for Streamable HTTP POST requests specifically.